Text alone or text with attachments: a user turn for Claude can be either, and the beta Anthropic Rust SDK uses the same constructor for both. For attachments, pass an array where each image or document ends in `.into()` while the written part comes from `ContentBlockParam::text()`:

```rust
let question = MessageParam::user([
    ImageBlockParam::from_base64("iVBORw0KGgo=", Base64ImageSourceMediaType::Png).into(),
    DocumentBlockParam::from_file_id("file_abc123").into(),
    ContentBlockParam::text("How do these compare?"),
]);
```

For words only, a string like `"Hello, Claude"` goes straight into `MessageParam::user()`.